**Which setting caps memory for a containerized Claude Code self-hosted runner? We use a mix of Kubernetes, Docker and Compose.**

Use `limits.memory` on Kubernetes, `--memory` on Docker, and `mem_limit` in a Compose file. For the limit to protect sessions from one another, run one runner per container at `--capacity 1` and set the value to one session's memory, with 4 GiB as the suggested start.

Check the total as well. The limits of all containers on a host should add up to less than the host's memory, because if the host itself runs out, the kernel can kill processes anywhere on it. Claude Code self-hosted environments, where these runners execute cloud sessions, are in public beta on Team and Enterprise plans.